**Q: I never gave Claude Code an endpoint for Claude Platform on AWS. How does it know which URL to call, and can I change it?**

Claude Code builds the base URL from your AWS region, using this pattern:

```
https://aws-external-anthropic.{region}.api.aws
```

With a region of `us-east-1`, for example, the result is `https://aws-external-anthropic.us-east-1.api.aws`. The region itself is resolved with the same order of precedence that Claude Code applies for Amazon Bedrock, so anyone familiar with that setup will find the same behavior here. To replace the computed address, set the `ANTHROPIC_AWS_BASE_URL` environment variable, which overrides the URL directly.